A solo developer behind a farm-records summarizer runs on a thin budget. His fear is that a large cooperative's account will run dry overnight and the cooperative's thousands of jobs will roll onto his bill.

Linked billing, the beta feature of Claude Platform OAuth on the Claude API that lets customers pay through their own Claude organization, has no such fallback. When Anthropic can't bill the customer for a request, the Claude API refuses it. The charge is never moved to the developer.

His code then decides what to do with the refusal. It can report the failure to the cooperative, or send the request again as one he pays for, by setting `bill_to` to `self` in the `billing_policy` body field or leaving `billing_policy` out. Paying himself isn't possible if Anthropic has limited his organization to billing customers.